**Batch processing with loops**

Batch processing with loops is a programmatic tool calling pattern on the Claude API in which a supported model, such as `claude-opus-5-6`, writes code that calls your tool once per item. It needs the code execution tool at `code_execution_20260120` or later. This Python runs in the container: it awaits `query_database` with a dict of arguments, parses the JSON result, and prints only the top region.

```python
regions = ["West", "East", "Central", "North", "South"]
results = {}
for region in regions:
    rows = json.loads(await query_database({"sql": f"<sql for {region}>"}))
    results[region] = sum(row["revenue"] for row in rows)

top_region = max(results.items(), key=lambda item: item[1])
print(f"Top region: {top_region[0]} with ${top_region[1]:,} in revenue")
```